Turbine sensor data at a wind-farm maintenance firm sits behind a key that Claude uses from Slack. An engineer inherits the job of replacing that key. She didn't set up the original, and several colleagues have had edit access since.

Her first step is to read what is stored. The key lives in a credential in a Claude Tag Bundle, which holds secrets for outside services. The credential's hosts and settings, including any token endpoint, apply to the new secret, and someone else might have changed them. With the Claude Tag API (beta, Claude Enterprise organizations only), retrieve it in Python:

```python
import anthropic

client = anthropic.Anthropic()

credential = client.beta.organization.claude_tag.bundles.credentials.retrieve(
    "apc_01SvpyRQK3nN6eH9uhRA7n1q",
    bundle_id="capp_011CZkZjLP1cWxj5EtMmdgbq",
)

print(credential.display_name, credential.allowed_hosts, credential.path_prefixes)
```

The response doesn't include the secret. She sends the update with the new secret only after confirming that every host and setting is expected.